A craft brewery's inventory assistant started as text-only chat. Now the developer wants it to run scripts over stock spreadsheets, call an in-house keg-tracking function, reach a supplier's MCP server and follow packaged brewing procedures. She has been describing all of this in the prompt, with nothing actually connected.

Claude Managed Agents attaches these capabilities through three optional array fields on the agent, the persisted, versioned configuration that sessions reference:

- `tools` holds the agent toolset, MCP toolsets and custom tools such as the keg tracker.
- `mcp_servers` holds MCP server connections, including the supplier's.
- `skills` holds skill references, up to a maximum of 500.

All three are top-level fields beside the required `name` and `model`, because the API is flat. An agent that needs none of them leaves them out. The brewery adds them by updating its existing agent in place.